**Q: Do AI agents need an assigned role, or is that only for the people on the team?**

Both need one. In Claude Academy's course "Building Effective Human-Agent Teams," every human and every agent on a human-agent team gets a defined role, along with the right tools for the job. Treating the agent as a helper with no stated job leaves out half of that guidance.

Clear roles are one of the course's four principles of healthy human-agent teams, alongside a written north star (the team's goal), gradual release, and the right information access. When you assign an agent its role, assign the tools that role requires at the same time, and do the same for each person.